**The reply from `claude-opus-5-6` holds just an answer with no reasoning in it. Does that mean thinking never ran, since my OpenAI SDK call didn't request it?**

An answer-only reply doesn't show that thinking was off. Claude 5 and later models, including `claude-opus-5-6`, and Claude Mythos Preview have thinking on by default, so through Claude's OpenAI SDK compatibility layer you leave the `thinking` field out. This Python call is complete as written:

```python
response = client.chat.completions.create(
    model="claude-opus-5-6",
    messages=[{"role": "user", "content": "Who are you?"}],
)
```

You see no reasoning because the compatibility layer doesn't include Claude's thinking in its response. If you want visibility into it, move to the native Claude API, which can return summarized thinking.